Function calling and incremental display often meet in one Messages API application, such as a Ruby chat UI that streams replies and lets Claude call tools. For the tools, Claude can draw on conceptual foundations plus language-specific examples, with the beta tool runner covered where available. For the interface, it can draw on streaming implementation details. Both bodies of material come from `claude-api`, Anthropic's open-source Agent Skill.